**Device requirements for the Salesforce plugin in Claude Desktop**

Claude Desktop 20.12914.0 is the dividing line for one device requirement of the Salesforce plugin setup: on earlier versions, devices need Git installed to fetch the Salesforce marketplace. The network requirement does not depend on the version. All devices need outbound HTTPS access to `github.com`, `api.salesforce.com` and the organization's Salesforce login host.